**When a home-made answer table falls short**

Lin built her own shortcut for a recipe assistant that uses Claude through Amazon Bedrock: a table that saves finished answers to questions already asked. It rarely helps, because cooks ask new questions about the same long cookbook chapter.

Prompt caching fits better because it stores something different. Claude keeps its preprocessing work on an input (tokenizing, creating embeddings for each token, adding context from surrounding text) in a cache instead of discarding it. The cache acts like a lookup table that maps specific input messages to their corresponding computational results. One entry would pair the message holding the chapter with the work done on it.

When a later request includes that same message, Claude can check the cache, reuse the stored work, and then generate output text for the new question. The cache lives for 5 minutes.